**Blocking an action when its hook fails**

A hook callback can fail in two ways that matter here: it can throw, or it can return output that is not valid. To have either failure block the action, an app built on the Claude Agent SDK for TypeScript sets `onFailure: "block"` on the hook matcher. This option arrived in version 0.3.317, the same release that began putting a warning message in the stream for a failed hook callback.